Patrons of a public library can ask a website assistant whether a title is on the shelf. The catalogue's remote MCP tool server also exposes staff tools, such as waiving fines and withdrawing books, and the developer wants Claude limited to two lookups.

With the beta MCP connector on the Claude Messages API (flag `mcp-client-2025-11-20`), the `mcp_toolset` entry in `tools` accepts two optional fields. `default_config` sets defaults for all of the server's tools, and `{"enabled": false}` there gives allowlist mode. `configs` holds per-tool overrides keyed by tool name.

```json
{
  "type": "mcp_toolset",
  "mcp_server_name": "catalogue",
  "default_config": {"enabled": false},
  "configs": {
    "search_titles": {"enabled": true},
    "check_availability": {"enabled": true}
  }
}
```

All tools start disabled, and the overrides switch on the two that patrons need. The name `catalogue` must match a `name` in `mcp_servers`.